**Claude Code scheduled tasks**

Scheduled tasks are one of the ways Claude Code works when you're not at your terminal. The trigger is a schedule that you set, and the setup is to pick a frequency. Claude can run a scheduled task in any of three places: the CLI, Desktop, or the cloud. Scheduled tasks are best for recurring automation, with daily reviews as a typical example.